**The Compliance API and Cowork**

The Compliance API covers Claude Cowork (via Claude, Claude Desktop, and Claude Mobile) and Claude Code (via CLI and Claude Desktop) alongside Claude chats. It provides one audit trail in which every session is attributable to an individual user. Organizations that already use OpenTelemetry monitoring for Cowork, the Team and Enterprise feature that streams Cowork events to a collector, can run it and the Compliance API in parallel.